Retrieving a user's ZAK token in Zoom is done with the API called Get the user's ZAK. The classic OAuth scope list in the Zoom plugin for Claude (anthropics/knowledge-work-plugins) has a scope for which this API is the only entry. Its description is "View user’s zak token", and its name is `user_zak:read`.